Anthropic's pdf skill, in the anthropics/skills repository, adds watermarks with the Python library pypdf. It loads the first page of a watermark PDF, calls `page.merge_page(watermark)` on every page of the document, adds each page to a `PdfWriter`, and writes the result.

```python
from pypdf import PdfReader, PdfWriter

watermark = PdfReader("watermark.pdf").pages[0]
reader = PdfReader("document.pdf")
writer = PdfWriter()

for page in reader.pages:
    page.merge_page(watermark)
    writer.add_page(page)

with open("watermarked.pdf", "wb") as output:
    writer.write(output)
```